**Q: Are citations and prompt caching incompatible on the Claude API? I can't find a way to mark a citation as cacheable.**

A: They work together; you're aiming at the wrong level. A citation is a sub-content block, meaning that it lives inside another block, and Claude prompt caching can't cache sub-content blocks directly. The thing to cache is the top-level block.

With citations, that means the document content blocks that supply the cited material. Suppose users ask repeated questions about a product manual and the answers cite it: mark the manual's top-level document block with `cache_control`, and later requests can read it from the cache while still using citations.